Usage invoices from a white-label chatbot platform pass Claude costs on to tenants, and one tenant complains of being overcharged for reused prompt content. The billing code assumes that such tokens always cost one tenth of normal input.

Prompt caching reads, meaning tokens served from a stored prompt, are billed as a share of the base input price, and the share depends on the model:

- 2.5% on Claude Fable 5.2, Claude Mythos 5.2, Claude Fable 5.1 and Claude Mythos 5.1
- 5% on Claude Opus 5.6, Claude Opus 5.5, Claude Sonnet 5.6 and Claude Sonnet 5.5
- 10% on models such as Claude Sonnet 4.6

The tenant uses Claude Opus 5.6, whose $4 base input makes a read $0.20 per million tokens, not $0.40. On Claude Sonnet 4.6, 10% of $3 is $0.30. The billing code needs a per-model lookup.